Per-token prices are all the finance lead at a dental-scheduling software company looked at when ruling out Claude Opus 5.5 for an agent that repairs failing tests. Price per token leaves out how many tokens a model spends on each job. On Claude Platform, compare models on cost per completed task, and include the effort setting, which trades cost for intelligence, in the comparison.

On Anthropic's 478-problem SWE-bench Pro subset, Claude Opus 5.5 at `low` effort did less work per task than Claude Sonnet 5.5 at its default, `high`. It produced a little over half of Sonnet 5.5's output tokens and a little over a third of its cache reads, meaning earlier prompt content billed at the cached rate. Each figure pools two runs from September 2026. The team should run both configurations on its own failing tests and divide spend by tests fixed.